Three teams at a robotics company host agents on lab machines. One wants something that simply works, one wants a fresh virtual machine per job, and one already has code that picks up jobs.

The Python, TypeScript, and Go SDKs offer a helper for each case in self-hosted Claude Managed Agents (beta):

* `EnvironmentWorker` covers polling, setup, and tool runs from end to end. It suits most cases, including the first team's.
* `work.poller()` (TypeScript: `new WorkPoller()`; Go: `environments.NewWorkPoller()`) polls the work queue and hands over each claimed session. The second team decides what happens next, launching a sandbox rather than running tools in process.
* `client.beta.sessions.events.tool_runner()` (TypeScript: `client.beta.sessions.events.toolRunner()`; Go: `client.Beta.Sessions.Events.NewToolRunner()`) executes the tool calls of one session, given its ID and a tool list. The third team has claimed the work already and needs only this.